**Q: New here. How do I see how many tokens my Claude Code session has burned? A teammate's screen looked different from mine.**

Type this command inside the session:

```
/usage
```

It shows what the current Claude Code session used, and the number to look for is the session's token total. The rest of the screen varies by plan, which can explain why your teammate's view and yours don't match.

Keep in mind that the token count covers only the session you are in. If you want to compare several sessions, for example the same prompt at different effort levels, check `/usage` at the end of each one and write the total down before leaving.